Some Claude Enterprise organizations want to stop members from sharing projects, the persistent workspaces that hold conversations, reference files, and custom instructions. Others want to disable public projects. Either restriction can cover everyone in the organization or be set by role, and administrators apply it through the admin controls for project sharing. Anthropic suggests revisiting project visibility defaults as usage grows.